One morning the class-booking agent of a fitness studio chain turns out to have been retired by a contractor, although the contractor's AWS policy denied `aws-external-anthropic:Delete*`. The developer had assumed that this wildcard protected agents. On Claude Platform on AWS, agents have no hard delete; they can only be archived. The IAM action for that is `ArchiveAgent` (`POST /v1/agents/{id}/archive`), and its name does not match `Delete*`, so the deny had no effect on it. A policy meant to shut every write route under `/v1/agents` must deny these three actions:

```text
aws-external-anthropic:CreateAgent
aws-external-anthropic:UpdateAgent
aws-external-anthropic:ArchiveAgent
```

With those denied, the contractor cannot add, change or archive agents.